**Decision guide: slow work beside server tools, MCP, and programmatic tool calling**

This guide is for Claude Messages API applications that use async tools, meaning that a custom tool call gets an immediate `tool_result` with `status: "running"` and a second, late result when the work ends.

**Before any request: who should call the slow tool?**

- *Claude directly.* Leave `allowed_callers` out of the tool definition, or set it to `["direct"]`. Direct calls can be async, which suits test runs, builds, and other jobs that take minutes.
- *Claude's code, through programmatic tool calling.* The code gives the application roughly 4 minutes to return a result. For longer work, send a final result before that time is up stating that the job is still going, and let a later tool call supply the output.

**After a response: is a server-side call pending?**

A `server_tool_use` or `mcp_tool_use` block is pending when no later block in the response refers to its `id` through `tool_use_id`. If one is pending, choose by `stop_reason`:

| `stop_reason` | Keep the response in `messages`? | What follows it |
| --- | --- | --- |
| `pause_turn` | Yes | No `user` message. Late results go out after the next unpaused response. |
| `tool_use` | Yes | One `user` message that answers the `tool_use` blocks |
| Anything else, such as `max_tokens` | No | The response is omitted entirely. |

**When the user has typed something: can it go now?**

Not while a server tool call, an MCP connector call, or a run of Claude's code remains unfinished. During that time a `user` message accepts `tool_result` blocks only, so store the text and send it after a response in which all such work is complete.